The Cyber Verification Program is Anthropic's route for vetted organizations to get dual-use capabilities and reduced safeguards on Claude Opus and Sonnet models. It covers accepted teams doing legitimate cybersecurity work on systems they are authorized to protect, and it minimizes interruptions to that work. On August 21, 2026, Anthropic said that in the coming weeks it would expand the program to include broader dual-use capabilities on Opus and Sonnet, with Mythos-class access to follow.